**`resources/read` for MCP skill files**

`resources/read` is how clients of the Model Context Protocol (MCP) Skills extension fetch skill instructions (`SKILL.md`) or supporting files. The file's URI goes in `params.uri`.

```json
{
  "jsonrpc": "2.0",
  "id": 3,
  "method": "resources/read",
  "params": {
    "uri": "skill://code-review/SKILL.md"
  }
}
```

The result holds a `contents` array whose items have `uri`, `mimeType` (such as `text/markdown`), and `text`, plus `resultType: "complete"`, `ttlMs`, and `cacheScope`. This example uses protocol revision `2026-07-28` or later and omits the required `_meta` request metadata, which every request MUST include.